An unsupported attachment makes a Claude Tag Bundle almost entirely unchangeable through the Claude Tag API, which is a beta for Claude Enterprise organizations only. Most attachments outside channels, group direct messages, workspaces, Slack defaults, and channel rules fall in this class, with a project and an Enterprise Grid as a whole as two examples. One change remains possible: deleting the Bundle's credentials. Every other change to its contents returns `400` with `bundle_attachment_not_supported`.